**`deploymentMode` and `disableDeploymentModeChooser` when moving to the admin console**

The keys `deploymentMode` and `disableDeploymentModeChooser` are the ones to remove if **Or sign in with Claude.ai** is missing in Claude Desktop. That option is needed to move a device to the Enterprise Admin Console when its managed profile sets an inference provider or bootstrap keys. Remove `deploymentMode` from the managed profile (the macOS configuration profile, Windows registry policy, or Linux `/etc/claude-desktop/managed-settings.json`). Remove `disableDeploymentModeChooser` from two places: the profile and the bootstrap server's response.